The Zoom plugin's team-chat skill names two pitfalls for multi-step workflows built on the Zoom Chatbot API, and one of them concerns logging. It tells developers to avoid storing PII, meaning personally identifiable information, in logs. The other pitfall is that webhooks can be delivered more than once. The plugin is partner-built and sits in Anthropic's knowledge-work-plugins GitHub repository.